**The four error codes of Claude's code execution tool**

Error handling for the code execution tool in the Claude Messages API has four strings to match: `execution_time_exceeded`, `too_many_requests`, `unavailable`, and `invalid_tool_input`. The string is delivered in a field called `error_code`, within the `content` of the response's `code_execution_tool_result` block. An application knows to look for it when that nested object has the type `code_execution_tool_result_error`.